**Which permission mode a session dispatched after `←` starts in**

When a user presses `←` in a Claude Code conversation to reach agent view (research preview) and dispatches a new background session there, two permission modes could apply: the one from the conversation just left, or the one the target directory configures. Versions before v2.1.257 always used the first, ignoring the directory's choice. Claude Code v2.1.257 reversed the priority, so the directory's mode came first and the earlier conversation's mode served only as the fallback when the directory set none. The directory expresses its choice through `permissions.defaultMode`.